Claude Opus 4.8 uses adaptive thinking, a mode in which the model itself decides how much to think. Developers steer that decision with the effort parameter, whose default for Claude Opus 4.8 on the Claude API is `high`. A different mode, extended thinking, is controlled manually through `budget_tokens`, and it is the mode found on earlier Claude models.